**Q: So we want to argue the plaintiff knew what he was getting into, and also that he sat around afterward and let his losses grow. What would the claim-chart skill in claude-for-legal have us prove?**

Those are two defenses in the element templates of Anthropic's claude-for-legal repository.

The first is assumption of risk. Its baseline requires the plaintiff's actual knowledge of the risk, his voluntary acceptance of it, and an injury resulting from that risk.

The second is failure to mitigate damages. Its baseline requires showing that the plaintiff could have reduced damages by reasonable effort, that he failed to make that effort, and the amount by which damages could have been reduced. Both lists are baselines; confirm them against the controlling pattern instruction or statute.